**Adding up payloads gives a different total**

Payloads of about 20, 7,800 and 13,000 tokens sum to roughly 20,820 in Anthropic's sample tool loop. That sum includes repeats: three copies of the original user message and two of the first assistant reply. With every message counted a single time, 19,000 tokens came off a 100,000-token allowance. The allowance is a task budget, set through `output_config.task_budget` in a Claude API beta (header `task-budgets-2026-03-13`). Cumulative input sent and prompt-cached input are both unsuitable as stand-ins for its spend.